Automatic retries in the Anthropic Ruby SDK repeat a Claude API request up to two times by default, making three attempts in all. They apply to certain errors: connection errors, timeouts, 408 Request Timeout, 409 Conflict, 429 Too Many Requests, and 5xx server errors.